`available`, `requires_organization_key` and `unavailable` are `comments_status` values in the Compliance API's Security posture schema, beyond the `not_enabled` and `not_permitted` that the endpoint returns. With `available`, comments were read, so a `null` `comment` means none exists or it was saved moments ago. With `requires_organization_key`, the key was not created in the organization (a parent-organization key, for instance), every `comment` is `null`, and retrying does not help. With `unavailable`, comments could not be read for this response; a later request might succeed, but some causes last until the customer acts. Read any unknown value as `unavailable`.